**How to turn on Code Review for GitHub pull requests**

Code Review is an Anthropic-hosted service that reviews pull requests (PRs) through the Claude GitHub app. It is offered on Team and Enterprise plans. All of the work happens on Anthropic's infrastructure, so setup consists of configuration, with nothing to build or host.

Before starting, check two roles. The person enabling the service must be an Owner of the Claude organization. When that person isn't also an owner of the GitHub organization, someone who is must install and link the Claude GitHub app first.

1. As an Owner, open the Claude Code admin settings and find the Code review section.
2. Turn on the **Allow code review** switch, which starts the setup.
3. Install the Claude GitHub app.
4. Pick the repositories that the app should watch.
5. Decide when reviews run. There are three choices:
   - once, when a PR opens;
   - on every push to the PR;
   - only when someone comments `@claude review`.

**What to expect afterward.** Each time a review runs, a set of review agents studies the diff in the context of the full codebase instead of reading the changed lines in isolation. Their findings are deduplicated and ranked, which leaves a handful of real issues rather than a wall of nitpicks. Every finding arrives as an inline comment from Claude on the specific line it concerns. The comment carries a severity tag, an explanation and a suggested fix. For an overview of the whole review, open the check run, which holds a summary table.